A library developer working on the Anthropic SDK for Java has a declaration that must stay exactly as it is, because other code reaches it through reflection. The style checker flags it, and he has no intention of ever changing it.

The anthropics/anthropic-sdk-java repository handles this case with an annotation at the declaration itself, naming the detekt rule that produced the finding:

```kotlin
@Suppress("RuleId")
```

Here `RuleId` stands for the ID of the rule being silenced. This form is meant for permanent, intentional exemptions, and a reflection contract like his is the example given for it. Its advantage is that it keeps the reason next to the code. The alternative, the detekt baseline in `config/detekt/baseline-*.xml`, serves a different purpose: it holds pre-existing violations that are meant to be fixed later.